Ravi built a trip-comparison agent with the Claude Agent SDK. When a traveller asks about four cities, the agent needs a price lookup and a weather lookup for each. None of these lookups changes anything, so he sees no reason for one to wait on another.

His lookups are custom tools, the functions he defined for Claude to call. To let Claude call custom tools in parallel, he sets the tool annotation `readOnlyHint: true` on them. The condition is that the tool has no side effects. The price lookup and the weather lookup qualify because they only fetch information. His third tool, which books a ticket, does have a side effect, so he leaves `readOnlyHint: true` off that one and marks only the two lookups.